**`awsCredentialExport` and Bedrock credential caching in Claude Code**

`awsCredentialExport` supplies credentials when Claude Code is used with Amazon Bedrock, and the caching of those credentials changed in version 2.1.176 on June 12, 2026. The release began caching them until their `Expiration`. In earlier versions the cache period had been a fixed 1 hour.